**Reusing a product manual as the system prompt**

A Python app that passes a long product manual as `system` on every Claude API call sends the same context repeatedly. The least-effort remedy is automatic prompt caching, where the last cacheable block gets cached: full cost on the first request, a lower price for the cached portion afterwards. It is switched on with one top-level argument, `cache_control={"type": "ephemeral"}`.

```python
response = client.messages.create(
    model="claude-opus-5-6",
    max_tokens=16000,
    cache_control={"type": "ephemeral"},
    system=manual_text,
    messages=[{"role": "user", "content": "How do I reset the device?"}]
)
```